**Briefing: Keyword Research Skills, a Claude plugin by Automations.app**

Keyword Research Skills - Automations.app is a plugin in the Claude marketplace. Its maker is Automations.app, and it is filed under three categories: Marketing, APIs and Websites. The listing carries the Verified developer tier, which means that the plugin comes from a developer whose identity Anthropic has verified.

**What it offers.** According to its marketplace listing, the plugin contains 12 read-only keyword research skills for SEO (search engine optimization) and PPC (pay-per-click advertising). The listing names seven kinds of work that the skills cover:

- discovering keywords
- analyzing search intent and SERPs (search engine results pages)
- clustering topics
- finding content gaps
- assessing difficulty
- prioritizing
- reviewing negatives

**Where research begins.** The first item on that list has its own skill, `keyword-discovery`. Automations.app describes it as the skill to use when starting research for a market or product. It finds keyword ideas from four kinds of input: seed topics, customer language, first-party query exports and authorized keyword data. A team at the start of a project can therefore draw on the topics it already has in mind, the words its customers use, its own exported queries, and keyword data that it is authorized to use.